A `session.usage` event, the cumulative usage snapshot of a Claude Managed Agents (beta) session, is sent on two occasions:

* Immediately before the session goes idle, no matter what the stop reason is.
* When a thread pauses at a session budget, the session's spending cap.

Both are idle transitions. There is no timer behind the event, so it should not be expected at regular intervals while the agent is working.